Theo, an operations coordinator, repeats the same vendor-report and meeting-recap requests with Claude each week. During a cloud Cowork session, a card appears suggesting that these routines be saved for reuse, and he wants to know what it is.

The card comes from `propose_skills`, one of the built-in tools in Claude Code's tool set. It shows a card of proposed skills, which are reusable prompt-based workflows, for you to review and save to your claude.ai account. Theo can read through the proposals and save the vendor-report skill to his account. The tool is available only in some Projects sessions and some cloud Cowork sessions, so he should not expect it in every session. Its exact name is lowercase with an underscore, `propose_skills`.